A food blogger notices that the title on her latest Instagram video gets cut off when people look at her profile, so "Ten-Minute Lentil Soup" loses half its words. She wants the next still image to read properly wherever it is previewed, and she doesn't want it to show a fancier dish than the one she cooks.

Instagram Reels Skills - Automations.app, a plugin in the Claude marketplace, has an instruction-only skill for this called `reels-cover-frame`. It plans a Reel cover that is truthful and readable, along with a text hierarchy, meaning the order of prominence among the words on the cover. The plan is meant to survive current feed and profile preview cropping.

Planning for cropping deals with her clipped title, and the requirement that the cover be truthful matches her wish to show the real soup.